**What does commercial-legal's nda-review check about how long an NDA lasts?**

Three things. The nda-review skill in Anthropic's claude-for-legal repository directs Claude to check the initial term length, the survival period for confidentiality obligations after the term ends, and whether trade secrets are carved out with longer protection. The skill hardcodes no thresholds for these. Each is measured against the team's playbook, the set of positions stored in `~/.claude/plugins/config/claude-for-legal/commercial-legal/CLAUDE.md`. When the playbook doesn't cover one of the three, such as the trade secret carveout, Claude is instructed to ask.